# Superseded Versus Retired or Deprecated: A Comparison from `model-check`

When the `model-check` command of the Claude Cookbooks repository (anthropics/claude-cookbooks) meets an older Claude model ID in a pull request, it does not treat every such ID alike. It defines two kinds of older model and requires Claude to state which kind it found.

| | Superseded | Retired or deprecated |
|---|---|---|
| Definition | Still served, but a newer model exists in the same family | Listed as Retired or Deprecated on the model-deprecations page |
| Examples the command gives | `claude-opus-5`, `claude-opus-4-8`, `claude-sonnet-5`, `claude-sonnet-4-6`, `claude-fable-5` | Any `claude-3-*` ID, `claude-opus-4-0`, `claude-opus-4-1`, `claude-sonnet-4-0`, `claude-sonnet-4-5` |
| What Claude does | Recommends updating to the latest model in that family | Flags the reference as must-fix |
| Stated exception | A pin with a documented reason is noted, and Claude moves on | None stated |

The difference in severity follows from availability. A superseded model is still being served, so the command asks for a recommendation. For the other group, the command's reason for the must-fix label is that requests to such a model either fail now or will fail after its retirement date.

The exception for superseded models is tied to documentation. A file may pin such a model for a documented reason, and the command names three: pricing tables, recorded eval or benchmark results, and model-specific billing behaviour. In those cases Claude records that the pin exists and does not recommend the update.

Close version numbers can fall on opposite sides. Among the command's examples, `claude-sonnet-4-6` is superseded while `claude-sonnet-4-5` is retired or deprecated.